**Q: Am I reading it correctly that the cloud login step in the Claude Security samples is skipped for pull requests that come from another repository?**

You are. In the Claude Security plugin's sample GitHub Actions workflows, the sign-in steps for Amazon Bedrock (`aws-actions/configure-aws-credentials@v4`) and Microsoft Foundry (`azure/login@v2`) carry the same condition:

```yaml
        if: github.event.pull_request.head.repo.full_name == github.repository || !github.event.pull_request
```

The first half is true when the pull request's head repository is the workflow's own repository. The second half is true when the event isn't a pull request, as with a scheduled scan. A pull request from a fork meets neither, so the sign-in step doesn't run for it.